**Q: I heard that real companies were already using self-hosted sandboxes with Claude Managed Agents when the feature was announced. True?**

That's correct. As of Anthropic's May 26, 2026 recap of Code w/ Claude London, teams including Amplitude, Clay and Rogo were already building on Claude Managed Agents with self-hosted sandboxes. The feature, announced at that conference in public beta, moves an agent's tool execution to an environment the customer configures, while the agent loop stays on Anthropic's infrastructure. For others who wanted to start, Anthropic pointed to its docs and cookbooks.